`runner-scaffold.mjs`, the Claude API skill's eval runner, is launched with `node` or `bun`, and the choice is simply whichever one is on PATH. Its command-line surface is these flags:

```
--variant
--model
--reps
--timeout-s
```

A variant is one version of the Claude app under test, stored in a directory named `baseline` or `v<N>`. A separate flag, `--approve-harness`, clears the harness-integrity gate and is for the user alone to pass.